`authorize_url` is a small Python helper for the last part of a pushed authorization request (PAR) in Sign in with Claude (beta). It takes the stored PAR result and builds the address for the browser, with `client_id` and `request_uri` as the whole query. `AUTH` is `https://auth.claude.com`, and `urlencode` comes from `urllib.parse`.

```python
def authorize_url(par: dict) -> str:
    query = urlencode({"client_id": CLIENT_ID, "request_uri": par["request_uri"]})
    return f"{AUTH}/oauth/authorize?{query}"


redirect_to = authorize_url(par)  # answer the click with a 302 to this URL
```

Your back end replies to the sign-in click with a 302 to the returned URL.